Yuki teaches secondary school history and knows exactly which passage of a PDF handout she wants marked. She has no use for suggestions and wants the mark made right away.

The `/pdf-viewer:annotate` command in the PDF Viewer plugin, published in Anthropic's GitHub repository anthropics/knowledge-work-plugins, has a manual mode for this case. By default, the command has Claude propose annotations and wait for approval. When the user gives explicit instructions, such as "highlight paragraph 3" or "stamp CONFIDENTIAL on every page", Claude is told to skip the proposal step and execute directly. One check stays in place: Claude must still confirm the result with a screenshot. Yuki writes "highlight paragraph 3", and the command's instructions call for applying that highlight without a proposal and then showing her the page.